**Q: Our stack has InfluxDB, Elasticsearch and CloudWatch behind Grafana. Which fields does each one need when I query through the API?**

Each datasource type adds its own fields to its entry in the `queries` array of Grafana's `POST /api/ds/query`. The grafana-api skill in Anthropic's claude-tag-plugins repository lists them for these three types:

- `influxdb` uses `query` for InfluxQL, or `rawQuery`. A Flux query also goes in `query`, together with `queryType: "flux"`.
- `elasticsearch` uses `query` in Lucene syntax, plus `bucketAggs`, `metrics` and `timeField`.
- `cloudwatch` uses `namespace`, `metricName`, `dimensions`, `statistic`, `region` and `queryMode`.

The field name `query` therefore means InfluxQL or Flux for InfluxDB and Lucene for Elasticsearch.